A finance analyst named Grace has a small report that shows each workspace's cap as a percentage of the company-wide cap. One morning it crashes on a division because the company-wide figure for one row is empty.

Her report reads the Claude API's List Workspace Rate Limits response, where each item in `limits` is a WorkspaceRateLimitValue. The `org_limit` field is the organization-level value for the same limiter type as the item, and it is given for reference next to the workspace's own `value`. Its type is number or null: it is `null` when the organization has no limit configured for that limiter type.

The empty figure is therefore a valid response. Grace changes the report to check `org_limit` for `null` first, print "no organization limit" for those rows, and compute `value` divided by `org_limit` only for the others.